**Q: Checking my understanding of srt on Windows: a sandboxed command can list what's in `AppData\Local`, but can't open the loose files there. Right?**

That's right. Under Anthropic Sandbox Runtime's Windows profile grant (alpha), which makes listed tool directories in your user profile readable to sandboxed commands, the folders along the route get limited access. The profile directory itself and every directory on the way to a listed or an excluded path, such as `AppData`, `AppData\Roaming`, `AppData\Local` and `AppData\Local\Microsoft`, can be listed and passed through. Their other files are not readable. In the profile directory, the two files on the grant's list are `.npmrc` and `.gitconfig`.